**Building a realistic test fixture**

To test without network access, a bakery-ordering app needs a fake reply for the call that proves an Access Transparency event was logged. The first draft includes a top-level field for the size of the log, which the real reply does not have.

An inclusion proof from the transparency log (beta, Compliance API) has four fields:

```json
{
  "type": "transparency_log_inclusion_proof",
  "leaf_index": 41,
  "hashes": ["<base64>", "..."],
  "checkpoint": "<signed note>"
}
```

`type` never varies, and `leaf_index` repeats the position sent to `GET /v1/compliance/transparency_log/inclusion`. `hashes` lists base64 sibling hashes. `checkpoint` is the log's latest signed statement, and the tree size lives inside it: the note's body lines are the origin, the tree size in decimal, and the base64 root hash. The fixture should put the size there, and the code under test should parse it from that string.